**Pulling a plugin from a private GitHub repository**

Can a synced marketplace in a Claude Team or Enterprise organization list a plugin kept in private GitHub code? On the organization's GitHub Enterprise host it can, provided the organization's GitHub Enterprise App is installed on that repository. On github.com it can when the plugin's repository and the marketplace repository share an owner. A personal GitHub account as owner tightens this: for marketplaces added on or after December 10, 2026, the plugin has to sit inside the marketplace repository. The github.com fetch goes through the Claude GitHub App.